**How can I see everything one person can actually access in Claude Enterprise?**

*Our people pick up several custom roles through different groups, and I can't tell where a given permission is coming from.*

Use "View effective role." In Organization settings > Members, open the "⋮" menu on the right side of the member's row and select that option. A modal lists every capability, admin permission and connector the member has across all of their roles. Each item carries a "Granted by" label naming the role that provides it, so you can trace a permission back to its origin. The same check works for a whole group: run it from Organization settings > Groups.